**Putting a new skills repo on the watchlist**

A repo qualifies as a skills repo for the Legal Builder Hub watchlist if it has either `skills/` or `.claude-plugin/`. Given a URL, Claude is instructed to fetch it, run that check and show the user the contents. Once the user confirms, the registry is written into the watched registries list in `~/.claude/plugins/config/claude-for-legal/legal-builder-hub/CLAUDE.md`. The procedure is the final step of the `registry-browser` skill, part of the Legal Builder Hub plugin in Anthropic's anthropics/claude-for-legal repository.